**Comparing the two anomaly detection skills in the Elastic plugin for Claude**

Among the skills in the Elastic plugin for Claude, two have nearly the same name: `elasticsearch-anomaly-detection` and `elasticsearch-anomaly-detection-explainer`. Both concern machine learning (ML) anomaly detection, but one operates jobs and the other interprets their results. The comparison below follows the descriptions in the plugin's listing on claude.com.

| | `elasticsearch-anomaly-detection` | `elasticsearch-anomaly-detection-explainer` |
|---|---|---|
| Main task | Creates and manages Elastic ML anomaly detection jobs via the API | Explains Elasticsearch ML anomaly detection scores, model behavior and result interpretation |
| Intended for | Setting up jobs on an index or data stream, configuring jobs and datafeeds, and opening, starting or stopping them | Questions about why a score is high or low, how the model learns, or what the numbers mean |

A request to set up a job on a data stream, or to stop a datafeed, matches the first skill. A user who is looking at a result and asks why its score came out high is asking the kind of question that the explainer covers.

These two sit beside four other skills in the same plugin. The remaining Elasticsearch skills are `elasticsearch-cluster-health` and `elasticsearch-esql`, and the two with the `cloud-` prefix are `cloud-onboarding` and `cloud-provisioning`.